**Troubleshooting: can't reach the Claude Enterprise workspace after a domain claim**

*Symptom.* Your organization claimed its email domain for Claude Enterprise, which closes personal Claude accounts (Free, Pro, Max or Ultra) on that domain. You go to claude.ai, enter your work email, and can't complete sign-in to the Enterprise workspace.

*Likely cause.* After migration, Claude sign-in runs through your organization's single sign-on (SSO) provider. If you haven't been set up in the company's identity provider (IdP), the system SSO relies on, you can't sign in to the Enterprise workspace. You are also signed out on all devices when a move finishes or your personal account closes, so an earlier session won't carry you through.

*Fix.* Contact your IT admin and ask to be added to the IdP.

*Prevention.* Raise this before the claim deadline rather than after it. If you know or suspect that you aren't in the IdP, ask the IT admin to add you while your personal account is still open. Timing also matters when you make no choice at all: the data download link emailed after the deadline expires after 24 hours, may work only once, and won't open until you can sign in.

*Related symptom: you can't bring your data.* "Bring what you can" requires that your admin has added you with a seat, so ask for one. Where the organization uses HIPAA readiness or customer-managed encryption keys (CMEK), the option isn't offered at all.